**Briefing: guardrails on editing a commercial-legal practice profile**

The `/commercial-legal:customize` skill, part of the Commercial Counsel plugin in Anthropic's claude-for-legal repository, edits the practice profile that records a team's playbook and escalation rules. It sets four limits on how Claude makes those edits.

**Sections are never deleted.** A request to "remove" something is handled by setting it to `[Not configured]`. Claude is then to explain what that setting means for how the plugin behaves.

**Contradictions are raised with the user.** Where a change would leave the profile at odds with itself, Claude is instructed to point out the tension and ask which setting the user wants. The skill offers two examples: an aggressive risk posture alongside the rule "every redline needs GC approval", and a sales-side orientation alongside a purchasing-side playbook position.

**Switching off a safeguard requires an explanation.** A user might ask to drop the `[review]` flag, skip the privilege header or remove `[verify]` tags. In that case the skill has Claude describe what the guardrail protects against and confirm that the user understands the trade-off. The skill describes three markers as load-bearing and says they should not be removed: the `[review]` flag, source attribution tags, and `[verify]` tags on cited statutes.

**Changes come one at a time.** Claude is not to put the user through the whole setup interview again. For each edit it is to display the present value, request the new one, describe the downstream effect, obtain confirmation, and only then write to the config.